A PHP storefront plugin writes product blurbs with Claude through a host's gateway that reads `X-Api-Key`. After upgrading, the developer puts that header in the client's `extraHeaders`. Ordinary calls pass, but some calls under `$client->beta` lose the header.

The client's `extraHeaders` is the wrong tool. A request with `extraHeaders` of its own replaces the client's, and every endpoint under `$client->beta` that needs a beta header has them.

The Anthropic PHP SDK for Claude API version `2026-10-21` sends the key as `Authorization: Bearer <key>`. A middleware, which is a function that receives a request and passes it on, moves the key back:

```php
use Anthropic\Client;
use Psr\Http\Message\RequestInterface;
use Psr\Http\Message\ResponseInterface;

$sendXApiKey = fn (RequestInterface $request, callable $next): ResponseInterface => $next(
    $request->withoutHeader('Authorization')->withHeader('X-Api-Key', $apiKey)
);

$client = new Client(apiKey: $apiKey, requestOptions: ['middleware' => [$sendXApiKey]]);
```

It removes `Authorization`, adds `X-Api-Key`, and hands the request to `$next`.